Opus is the model to choose in Claude Code for the hardest work. It is best for large-scale refactors, complex debugging, architecture decisions, and high-stakes changes. It is a poor match for trivial jobs: using Opus to fix a typo burns compute. Because Claude Code allows switching models mid-session with `/model`, you can move to Opus when a task calls for it and keep Sonnet, the recommended default, for everyday work.